Rafael runs IT for a university lab, where the group's Claude Code plugins sit in a folder on the department's shared drive. He has just corrected a typo in one plugin and is about to raise its version number and email everyone to update.

He can skip both steps. When users add a Claude Code plugin marketplace from a shared directory, Claude Code doesn't copy plugins whose sources are relative paths. It reads them straight from that directory. Rafael's saved edit reaches each researcher the next time they start a session, with no update step and no version bump. Anyone in the middle of a session can pick it up by running:

```
/reload-plugins
```

This in-place reading applies to plugins with relative-path sources in a marketplace added from a shared directory.